**Go-live checklist for self-hosted workers in Claude Managed Agents**

A self-hosted worker is a process on your infrastructure that claims work items from an environment's queue and handles the matching sessions. Confirm these points before launch.

- [ ] **Beta status accepted.** Claude Managed Agents, including worker monitoring and stopping, is in beta under the header `managed-agents-2026-04-01`.
- [ ] **Model supported.** The agent uses one of `claude-fable-5-2`, `claude-fable-5-1`, `claude-fable-5`, `claude-mythos-5-2`, `claude-mythos-5-1`, `claude-mythos-5`, `claude-mythos-preview`, `claude-opus-5-6`, `claude-opus-5-5`, `claude-opus-5`, `claude-opus-4-8`, `claude-opus-4-7`, `claude-opus-4-6`, `claude-opus-4-5-20251101`, `claude-sonnet-5-6`, `claude-sonnet-5-5`, `claude-sonnet-5`, `claude-sonnet-4-6`, `claude-haiku-5-5` or `claude-haiku-4-5-20251001`.
- [ ] **Platform chosen.** The beta covers the Claude API, Claude Platform on AWS, and Claude Models on Google Cloud (Anthropic managed). On Google Cloud you write the worker yourself, and it calls the Environments Work endpoints. Cloud platforms replace both the organization API key and the environment key with other credentials.
- [ ] **Retention understood.** A session is a stateful resource, so its transcript remains until you delete it. Managed Agents isn't eligible for zero data retention (ZDR), apart from self-hosted Managed Agents under Legacy ZDR.
- [ ] **Worker host free of the organization key.** `ANTHROPIC_API_KEY` is not set there, since that would put an organization-scoped credential within reach of agent tool calls.
- [ ] **Operations tooling runs elsewhere.** The queue statistics and stop endpoints accept either key. Call them with the organization API key from a machine other than the worker host.
- [ ] **Environment key available for lookups.** List Work Items refuses the organization API key and expects `Authorization: Bearer $ANTHROPIC_ENVIRONMENT_KEY`.